**Customer has never used Anthropic directly. Must they sign up before I send the link?**

*They only know Claude through our product, so I doubt they have an account.*

Signing up in advance isn't needed for the login. The enrollment link opens the Verification Portal at `portal.anthropic.com`, where organizations apply to Anthropic programs, and asks for an Anthropic account. Someone without one for the Claude Console or claude.ai creates it at that step.

The portal maintains its own login session, independent of the Claude Console and claude.ai. A person who belongs to several organizations selects which one to link to the user profile, and only an admin or owner of that organization can complete the link.